**Why the prompt feels longer than usual**

Grace writes grant applications for a community theater. With a chatbot she fires off one line and then follows up with "actually, can you also add the budget" and "can you also shorten it." Writing her first Claude Cowork prompt takes noticeably longer, and she wonders whether she is overdoing it.

She isn't. Prompting Cowork does take more upfront work than prompting a chatbot. The trade is in the timing: more of the back-and-forth happens before Claude starts, in place of five rounds of follow-up requests afterward.

In practice, Grace puts the details she would normally add later into the first prompt. She names the deliverable with its length, names the inputs such as her budget folder, and includes nuances like the funder's emphasis on youth programs.